A florist's web developer wants customers to pick a bouquet from a small panel inside the chat. Before writing it, he asks what happens, in order, between Claude using his tool and the panel showing data.

Such a panel is an MCP app widget, built with `@modelcontextprotocol/ext-apps`. The `build-mcp-app` skill in the mcp-server-dev plugin (anthropics/claude-plugins-official) lays out the sequence. Claude calls a tool that declares `_meta.ui.resourceUri`. The host fetches that HTML resource and mounts a fresh iframe for the call. The widget script sets its handlers and calls `await app.connect()`. The host pipes the tool's return value in, and `ontoolresult` fires. The widget renders, the user interacts, and the widget calls `sendMessage`, `updateModelContext` or `callServerTool` as needed.

```js
app.ontoolresult = ({ content }) => {
  const data = JSON.parse(content[0].text);
  renderUI(data);
};
await app.connect();
```

The handler is set first because the result may arrive immediately after connection.